# Briefing: before you extend the claude-quickstarts Slack agent

**Subject.** This briefing is for anyone adding credentials or editing the prompt of the agent behind the Slack × Claude Managed Agents bridge in `claude-quickstarts`.

**Exposure.** Any text a Slack user types becomes the prompt. The agent that reads it has the full toolset (`bash`, web fetch) under `always_allow`, so tool calls run with nobody approving a step, and its sandbox has unrestricted egress.

**Existing protection.** `src/agent.ts` places the message inside `<slack_message>` tags, and the system prompt instructs the agent to treat tagged text as data. The bridge's `skill.md` guide states that this makes it less likely that an injected instruction is followed, and that the possibility remains.

**Recommendations from the guide.** Secrets should stay out of the sandbox. A repo or MCP credential that you add should be scoped to what a hostile message should be able to touch. Moving `environments/slack-assistant.yaml` to `limited` networking with an allowlist is worth considering.

**Check which agent is answering.** If the bot still responds with an old prompt or model, look at the line the bridge prints at startup:

```
Using agent ... (from ...)
```

When it reads `from CLAUDE_AGENT_ID`, `claude-lock.json` (the file where `ant apply` records resource IDs) has no entry, and the bridge is using an ID from `.env` or `.env.local`. Bun loads both files, and an older setup of this bridge wrote IDs into them. Delete the stale lines, or run this in the bridge directory:

```bash
ant apply agents environments
```